A product manager for a news-summary feature gets a one-line eval report from engineering: the new Claude API configuration passes more test cases than the old one. She asks what it will cost to run and whether readers will wait longer, and the report has no answer.

Pass rate alone rarely answers the real question, which is some form of "what quality can I get for what cost and latency?" An eval should report performance metrics, meaning cost and latency, alongside quality for each variant. Absolute numbers come first: the pass rate, the cost and the latency of each configuration, side by side.

Laid out that way, the quality-versus-cost and quality-versus-latency trade-offs are visible on the page. Each performance metric should also be checked to confirm that it reflects the model under test and not the rig around it.